A developer at a wealth-advice startup has uploaded the firm's valuation method as a package of agent instructions. Now she is defining her agent in Python and is unsure how to point it at the upload. A short name like `"xlsx"` worked for the spreadsheet capability, so she wonders whether a name works here too.

In Claude Managed Agents, short names identify Anthropic skills. A custom skill is referenced by the ID it has in the Skills API, such as `"skill_abc123"`. That ID goes in `skill_id`, with `type` set to `"custom"`, in the `skills` list of `agents.create()`:

```python
agent = client.beta.agents.create(
    name="Financial Agent",
    model="claude-opus-5-6",
    system="You are a financial analysis agent.",
    skills=[
        {"type": "anthropic", "skill_id": "xlsx"},
        {"type": "custom", "skill_id": "skill_abc123", "version": "latest"},
    ]
)
```

The call sits in the SDK's beta namespace. The `version` field is optional for both kinds and defaults to `"latest"`.